**Q: I assumed the Claude Compliance API would list a project's owners first, then admins and so on, but the order looks unrelated to role. How are collaborators ordered?**

The order follows time, not role. List project collaborators (`GET /v1/compliance/apps/projects/{project_id}/collaborators`) sorts its `data` array chronologically by `granted_at`, the timestamp of when each collaborator was granted access. When two entries share the same `granted_at`, the tie is broken by the UUID of the underlying role assignment. That means a `"viewer"` entry can come before an `"owner"` entry, and users, groups and organization-wide grants can be interleaved. If you want the results grouped by `role` or `type`, sort them yourself after fetching them.